**Q: Our Claude Code sessions need cloud access. Can I just give the runner host's instance profile broad permissions and let sessions inherit them?**

Keep that identity narrow instead. The compute identity attached to a runner host, such as an instance profile or a node service account, should grant only what the runner itself needs. Sessions shouldn't inherit it; they should get their own credentials through your wrapper script. The runner is the process that executes model-directed code for Claude Code cloud sessions inside your network. To actually keep sessions off the host identity, you also have to block their access to the cloud metadata endpoint. All of this concerns self-hosted environments, in public beta on Team and Enterprise plans.